Before approving a chart-abstraction pipeline, an informatics lead asks a pointed question: once the extracted findings have been checked, does converting them to FHIR send them through a model again, where they might change? For the clinical-note-extract skill in Anthropic's anthropics/healthcare repository, the answer is no. The skill describes its FHIR export as "a deterministic transform over the validated records — no model call."

This works because each finding already carries three assertion axes, which are labels for how the note asserts it: `presence`, `temporality` and `experiencer`. These axes map directly onto FHIR. Presence sets `Condition.verificationStatus`, temporality sets `Condition.clinicalStatus` for historical and current findings, and an experiencer other than the patient routes the finding to `FamilyMemberHistory.condition`. The conversion applies these fixed mappings to records that the validation step has already processed.